Per-message `output_config.effort`, a beta feature of the Claude API, changes the effort level partway through a conversation. On Claude Sonnet 5.5 it depends on adaptive thinking. When the conversation runs with `thinking: {"type": "between_tools"}`, the setting for no up-front thinking, effort has to stay fixed: a per-message value different from the level already in effect produces a 400 error.